Thinking titles, the beta status lines that the Claude Messages API streams during thinking, aren't eligible for HIPAA readiness. For an organization that is HIPAA-enabled, any request carrying the `thinking-display-titles-2026-12-01` beta header returns a 400 error. Such an organization should leave the header out and set `thinking.display` to a value other than `"titles"`.